What limits is the Claude API applying to me right now? Anthropic's Developer Console gained a place to answer that question on June 27, 2024, when developers became able to look up the API rate limits in effect for them. The same update introduced a Usage tab and a Cost tab, making three new tabs in total. The one that displayed the current limits was named Rate Limits.